**Razorpay plugin: payment link and payout tools**

The Razorpay plugin for Claude includes two tools for payment links and two for payouts. Its marketplace listing describes the matching tasks as monitoring payment links and reviewing payout history. The payment link pair is shown first and the payout pair second.

```
fetch_payment_link
fetch_all_payment_links

fetch_payout_with_id
fetch_all_payouts
```